**Aren't "give Claude examples" and "use retrieval" really the same trick? Either way I'm pasting extra text into the prompt.**

Both add text to the prompt, but they make different things consistent. An example output shows Claude what a response should look like: which tags appear, in what order, and what each one holds. Retrieval hands Claude a fixed set of information to base its answers on, such as knowledge base articles.

Let the symptom decide. If your competitor reports come back in a different layout each time, add a sample report. If your help desk bot gives different VPN instructions to different people, supply the VPN article and tell Claude to check it first. The two can share a prompt: Anthropic's IT support example contains both knowledge base entries and a reply template.